**Dispatch in Claude Cowork**

Dispatch was a feature of Claude Cowork, and it has been retired. It isn't part of the unified Claude experience, the setup in which chat and Cowork share one conversation on Pro, Max, and Ultra plans and on Team and Enterprise plans where **Chat and Cowork unified** is turned on. Anthropic's help center explains the change in the article "What happened to Dispatch in Claude Cowork" at support.claude.com/en/articles/13947068.